**Q: I tweaked a string in my Claude Code mod mid-session, saved, and my tool call counter went back to zero. I never restarted. What happened?**

Claude Code hot-reloaded the mod. When you change and save the hooks module (the mod's JavaScript or TypeScript entry file) during an interactive session started with `--plugin-dir`, Claude Code reloads it, and a line in the transcript says the mod reloaded and lists its hooks. Each reload runs the exported `register` function again, so a counter like the one in the tutorial mod `first-mod` resets to `0`:

```javascript
let calls = 0
```

After the reload, that mod's `/tally` command starts counting again. Your edit takes effect without a restart: changing the spinner text to `' · tools used: '` makes the next spinner read `Thinking · tools used: 1…`. Use Claude Code v2.1.287 or later.